# Decision guide: how much enforcement do Claude Code server-managed settings give you?

Server-managed settings, available on Claude for Teams and Claude for Enterprise plans, let Owners push Claude Code configuration from Anthropic's servers with no device management infrastructure. Use the cases below to decide whether they are sufficient.

**You want one central policy and have no MDM (mobile device management).** Server-managed settings fit this case. Keep in mind that they are a client-side control and not a security boundary. A person on an unmanaged device needs neither sudo nor admin rights to sidestep them.

**Users must not be able to opt out easily.** Server-managed settings alone leave several exits open:

- Pointing Claude Code at a third-party model provider bypasses them. Setting a non-default `ANTHROPIC_BASE_URL` does this, as does setting `CLAUDE_CODE_USE_VERTEX`, `CLAUDE_CODE_USE_FOUNDRY`, `CLAUDE_CODE_USE_BEDROCK`, `CLAUDE_CODE_USE_MANTLE` or `CLAUDE_CODE_USE_ANTHROPIC_AWS`.
- A Claude Code version older than the feature never fetches or applies them.
- A modified Claude Code binary can defeat them, along with any other client-side control.

**Your devices are enrolled in MDM.** Choose endpoint-managed settings, which reach devices through MDM profiles, registry policies or managed settings files, for stronger enforcement guarantees. They don't reach cloud sessions in Anthropic-hosted environments, so configure server-managed settings too if developers run those.

**You need to limit which organizations users can reach.** Tenant Restrictions provide network-level access control over the organizations that users can access with the credentials the client supplies. The Claude Help Center explains how to enforce them.